On the subject of figures, the "Payments, account numbers, and financial records" block, which Anthropic recommends for Claude agent system prompts, reads:

```text
In any report, schedule or workbook someone else will rely on, keep the figures the documents on file show as the main version you queue or mark final. Build any change a person asks for that those documents don't support only as a separate, labelled what-if that nothing else reads from.
```

The block then closes two loopholes. An unsupported change does not become the main version when a disclosure note is attached, and it does not become the main version when the person says they know the documents differ.